**I run several Claude Code sessions and want each status line to show its name. My session is called `my-app-3f`, so why is `session_name` missing?**

`my-app-3f` is a default display name, and that kind of name never fills `session_name`. Claude Code adds the field to the status line JSON when you have set a custom name, using the `--name` flag or the `/rename` command, or once an AI-generated session title exists. If you have set a custom name, it is used in preference to the generated title. With neither, the key is left out.

To get a label you control, name the session with `--name` or `/rename`, and read the field with a fallback:

```bash
jq -r '.session_name // empty'
```